Claude Fable 5 stood out to one customer not only because it can execute multi-step workflows but because of "how little friction there is along the way." The customer, quoted on Anthropic's Claude for financial services page, also compared it with other models and said it showed an emergent ability to pull complex data and perform with an efficiency that wasn't previously possible.